# Troubleshooting `resumption_request_changed` in Resumable Messages

**Symptom.** On the Claude Messages API, with the Resumable Messages beta enabled (header `resumption-2026-10-08`), you send a resumption token to continue a stopped turn and the request returns `resumption_request_changed`.

**Check the key order first.** The JSON keys in `tools` and `output_config` must stay in the same order on the resuming request. Certain JSON libraries and databases reorder keys, so a request body that was saved and reloaded can hold identical values in a new order, and that can trigger the error.

**Check `thinking.block_binding` next.** This setting is allowed to change, but changing a field like it can alter the blocks that Claude sees. When that happens and the token came from a stop at `max_tokens` or at the server timeout (the time the API works on one request), the resuming request returns `resumption_request_changed`.

**Compare the request against the rules.** Besides the appended blocks and the token, only these can differ:

- `max_tokens`, `stream`, `server_timeout_minutes`, `service_tier`, and `thread`
- `cache_control`, other than the top-level value on a thread continue request
- `thinking.block_binding`
- The authorization tokens in `mcp_servers`

All remaining fields have to match, and so do the beta headers, the user profile, and the complete blocks. Two kinds of exception exist: the latest `container` ID, and the specific changes documented for combining Resumable Messages with other features and for refusals and fallback.